An organization on the Claude API is the usual home for user profiles that you use with Claude Models on Google Cloud (Google managed). A user profile stands for an end customer, and requests carry its ID for attribution. The one alternative is to create the profiles in an organization on Claude Platform on AWS. The holding organization's credentials serve only to manage profiles, while requests to Claude keep using your Google Cloud credentials.